**`PostToolUse` formatter hook in Claude Code**

A `PostToolUse` hook runs after a tool call. This one, in `.claude/settings.json`, makes Claude Code run Prettier on the file after every `Edit` or `Write` call:

```json
{
  "hooks": {
    "PostToolUse": [
      {
        "matcher": "Edit|Write",
        "hooks": [
          { "type": "command", "command": "f=$(jq -r '.tool_input.file_path') && npx prettier --write --ignore-unknown \"$f\"" }
        ]
      }
    ]
  }
}
```

The `matcher` field lists the only tools that trigger the hook. Since `Bash` isn't listed, a file that Claude edits with the `Bash` tool is not formatted by it.